**Q: I'm new to this. I got Claude Desktop from the Microsoft Store, and my SSH session complains that Kerberos isn't supported. Does it matter where I installed the app from?**

It does matter. The message `Kerberos isn’t supported` means that Claude Desktop on Windows is connecting with its own built-in SSH client, not Microsoft's OpenSSH client. If your copy came from the Microsoft Store, install Desktop with the download buttons on the Desktop page instead, so that it can use Microsoft's OpenSSH client for SSH sessions.

Replacing the Store install is the first step. Next, run `ssh -V` in PowerShell and look for `OpenSSH_for_Windows_` with version 9.4 or later. Install or update the OpenSSH client if you see anything else, then quit and reopen Desktop.